**Q: Which kind of workload is Claude's advisor strategy actually meant for?**

Serial work that is hard only in spots. The standard example is a coding agent that takes many turns between a few real decisions.

In this strategy a smaller model, called the executor, runs the loop. When it needs help it escalates on demand to a frontier model, the advisor, which supplies plans and corrections. Because the frontier model is called only at those moments, its cost scales with how often the executor gets stuck.

On an API request you enable this with the advisor tool, a beta feature. An advisor helps only when the executor consults it, so measure how often that happens on your tasks, and sweep effort on a single model before adding a second.